The Elastic Cloud Serverless plugin for Claude is powered by Kibana's MCP Server. Its Claude marketplace listing names what the plugin offers, including running ES|QL queries, exploring indices, investigating logs, managing cases, creating visualizations and orchestrating workflows, and then describes these as "all powered by Kibana's MCP Server."